Most integrations that start Claude Code routines over HTTP hold two secrets, the full fire URL and the per-routine bearer token, and send their request straight to that URL. They can do so without assembling the address by hand, since the Claude Code web UI presents URL and token together. Both appear at the point when an API trigger is added to the routine. The endpoint behind the URL is experimental.